Priya slept through an overnight outage and now has to explain it at standup and watch for a repeat. An incident block in the `oncall-handoff` report template, part of Anthropic's claude-tag-oncall plugin, gives her both. Its heading carries the date, a short title, the severity, the start-to-mitigated time with timezone, the thread link, and the incident channel link if one exists. Four lines follow. **What happened** is one plain-words sentence on what the service does and what happened, before any metric or monitor name. **Impact** gives a number, unit, window and percentage, and who noticed first. **Cause and fix** gives the confirmed cause with an evidence link and what changed, saying if the fix is temporary, or reads "undiagnosed, contained by `<action>`". **Watch for** links the metric or query that would show the problem returning.